Speko's plugin for Claude covers more than calls, transcription and narration: through it, Claude can also build voice agents and test them. According to the Claude marketplace listing, the testing happens in a simulated conversation, so no phone rings while an agent is being tried out. Voice agents on Speko are agents that make and take phone calls.